Quality control of skills, testing before rollout, and maintenance after deployment to keep them current and functional are the matters a legal team should settle in an intentional governance framework as Claude use widens. At that point, admin-managed plugin marketplaces carry the pilot's successful plugins and skills to more teams, and people joining the organization have encoded workflows from their first day. Anthropic's Claude for legal adoption roadmap calls this third phase Scale.